Multiagent orchestration and a tool loop can both be left to Anthropic when an agent on Claude Platform is complex and runs for a long time. History and files are then kept in sessions, so the application does not manage conversation history as it would on the Messages API. The prebuilt harness on managed infrastructure that provides this is Claude Managed Agents.